**I'm new to running this. When Claude Desktop moves to the admin console, does Claude still have people's memory, instructions and scheduled jobs?**

Mostly yes, provided automatic import is on in the Enterprise Admin Console and devices run Claude Desktop 5.11492.0 or later. Each of the three has an exception:

* **Memory** migrates unless the user paused it.
* **Global instructions and Instructions for Claude** migrate unless the user already set them in your organization.
* **Scheduled tasks** migrate together with their history, except one-time tasks whose time has already passed.

A user who had memory paused gets no migrated memory, and a user who already wrote instructions in your organization doesn't get the earlier ones copied in.